Five skills handle the long tail of consumer-facing features in one of Anthropic's reference agents: search-discovery, purchase-research, planning-goals, customer-care and memory-personalization. Grounding, product search, presentation rules, and cart and checkout semantics stay in that agent's system prompt instead of being loaded as skills. The agent organized this way is the shopping agent in the anthropics/commerce-agents reference implementation.